A quick way to confirm that the Claude Academy command-line MCP chatbot is set up properly is to ask it something simple, like "what's 1+1?". The question goes into the chat prompt that should appear once the Python project from "Claude with Google Cloud's Vertex AI" starts. That prompt comes from running `main.py` in the project directory, with `uv run main.py` under UV or the standard Python command:

```bash
python main.py
```